**`environment_variable` credentials in Claude Managed Agents**

`environment_variable` is a kind of credential that can be stored in a vault in Claude Managed Agents (beta). A vault is a store of secrets that Anthropic manages for the developer. Credentials of this kind are substituted into outbound requests at egress, meaning at the point where a request goes out. They exist alongside MCP credentials (OAuth with auto-refresh, or static bearer tokens), so vaults are not limited to MCP secrets.